**A push from a Claude Code cloud session is refused**

A developer in a Claude Enterprise organization with the unified HIPAA configuration may find that a cloud session can't push to a github.com repository, even though an Owner has enabled cloud sessions. There are two possible causes. The first is that the repository is public. The second is that the repository falls outside every linked installation of the Claude GitHub App, meaning the installations that the organization connected at Organization settings > **Git providers**.